**Sending only Claude's words back in a Skills conversation**

After an Agent Skill has finished a first request on the Claude Messages API, the history for the user's next question can hold just the text Claude wrote. This Python SDK example builds such a history from `response1`, the first response:

```python
messages = [
    {"role": "user", "content": "Create a sample sales dataset and analyze it"},
    {
        "role": "assistant",
        "content": "\n".join(
            block.text for block in response1.content if block.type == "text"
        ),
    },
    {"role": "user", "content": "What was the total revenue?"},
]
```

Execution state is preserved separately: the follow-up passes `response1.container.id` as `id` in its `container` object.